**Support reply: "I defined the wrong outcome. Can I swap it?"**

Thanks for the details on your Claude Managed Agents session (beta, header `managed-agents-2026-04-01`). You sent a `user.define_outcome` event asking for a quarterly forecast, then realized that you needed an annual one. The right fix depends on how far off the outcome is.

If the description and rubric are still correct and you only want to influence the approach, leave the outcome running and send a `user.message` event. The agent accepts direction while it works. It does not depend on such messages: left alone, it iterates until it succeeds or has no iterations left.

Your case sounds like a real replacement, so take these steps in order, because a session supports just one outcome at a time.

1. Send a `user.interrupt` event. Work on the current outcome pauses.
2. Watch the event stream for `span.outcome_evaluation_end` with `result` set to `interrupted`.
3. Send a fresh `user.define_outcome` event with the annual description and rubric. This follows the general rule for chaining: the next outcome goes in after the terminal `span.outcome_evaluation_end` event of the previous one.

The history of the quarterly outcome stays in the session after the swap.

One warning, since you noticed the mistake within seconds. The grader, which scores the work against your rubric, may not have begun evaluating yet. You will receive the `interrupted` end event anyway, because it is emitted whenever an interrupt hits a session with an active outcome. If no `outcome_evaluation_start` fired beforehand, the end event's `outcome_evaluation_start_id` is an empty string, so your code should not try to look up a start event with it.